**My understanding is that Claude Whiteboards is only for paid plans. I'm on Free, so I'm out of luck, right?**

That is mistaken. When Claude Whiteboards, the shared board for brainstorming with Claude, became generally available, Anthropic said it was rolling out to six plans: Free, Pro, Max, Ultra, Team, and Enterprise. The Free plan is on that list, though it comes with one stated limit. On Free, boards can't be shared by link or by invite. Anthropic described availability as a rollout at the time of the announcement and pointed people to the Help Center to get started.